**Q: Could someone show me the smallest "hello world" for the Claude API in TypeScript? I learn best from something tiny that I can poke at.**

This is the most basic form, using the `@anthropic-ai/sdk` package:

```typescript
import Anthropic from "@anthropic-ai/sdk";

const client = new Anthropic();

const msg = await client.messages.create({
  model: "claude-sonnet-5",
  max_tokens: 2048,
  messages: [{
    role: "user",
    content: "Hello, Claude",
  }],
});
```

The call sends one user message to the model `claude-sonnet-5` and limits the length of the reply with `max_tokens: 2048`. The response lands in `msg`. Before running it, get an API key from platform.claude.com and store it in `.env.local`. When you read the reply, note that `msg.content` is an array of blocks and not a plain string.